**Room Template scopes in Zoom CRC**

Room Template is a Conference Room Connector (CRC) endpoint group in the Zoom plugin's granular OAuth scopes reference. Scopes for a single template use the resource `rooms_template`, and the list scope uses `list_rooms_templates`. Each takes `:admin` or `:master` as its last part:

```
crc:read:rooms_template         (get)
crc:read:list_rooms_templates   (list)
crc:write:rooms_template        (create)
crc:update:rooms_template       (update)
crc:delete:rooms_template       (delete)
```